**Skills missing from a plugin you are working on**

If skills kept in a plugin's `.claude/skills` folder disappear when Claude Code is launched from a parent folder, launch it from inside the plugin folder instead. Since the release of November 13, 2026, version 2.1.325, a session begun higher up does not pick up those nested skills. The change concerns plugins supplied through `--plugin-dir`.